A product owner at an industrial equipment dealer is weighing a proposal. Field technicians search repair procedures on their tablets, and a wrong procedure at the top of the list can mean a wasted site visit. Her developer suggests letting Claude reorder the results, which makes each search slower and more expensive.

The proposal is re-ranking: after a hybrid search merges vector and BM25 keyword results, Claude receives them with the question and returns the most relevant documents in order. The Claude Academy course on Claude with Google Cloud's Vertex AI concludes that for many applications the accuracy improvement justifies the additional latency and cost, especially when precise retrieval is critical for the use case. The claim covers many applications, not all of them. Her technicians depend on the right procedure ranking first, which puts their search among the cases where re-ranking fits best.